Server-side fallback, the Claude API mechanism governed by the `fallbacks` request field, affects two points in a multi-turn conversation. The first is the response: what it holds after another model has taken over a refused request is documented both with streaming and without streaming. The second is the following request, because there is separate guidance on what to send back on the next turn. A conversational application has to account for both.